`filter[]` on the Claude API's beta List User Activity endpoint (`GET /v1/organizations/analytics/users`) also narrows `last_activity_date`, the row's most recent UTC day of counted activity. Only days that match the filter are considered. With `filter[]=rbac_group_id:{id}`, which scopes results to a role-based access control (RBAC) group, the date is the last day the user was active while a member of that group, consistent with the row's other metrics. Access requires a Claude Enterprise plan and an API key with the `read:analytics` scope, and the field is absent while last-activity reporting is not enabled.